`compliance_local_session_message` is the type of every entry in the `data` array of a Claude Compliance API local session transcript (Claude Enterprise organizations, sessions on users' machines). An entry has `id`, `role`, `model`, `created_at`, `provenance`, and `content`. Tool calls sit in assistant messages as `tool_use` blocks, and their `input` is a JSON-encoded string rather than an object. The output follows in a user message as a `tool_result` block whose `tool_use_id` names the call.

```json
{
  "type": "tool_use",
  "id": "toolu_01AbCdEfGhIjKlMnOpQrSt",
  "name": "Read",
  "input": "{\"file_path\":\"tests/auth_test.py\"}",
  "truncated": false
}
```